**Literal `~~` markers in Claude Code output**

Seeing `~~text~~` with its tildes printed, rather than with a line through the word, is what happens in Claude Code on a terminal that isn't auto-detected. An SSH session that doesn't forward `TERM_PROGRAM` is one situation where detection fails. Provided the terminal really can draw strikethrough, setting the environment variable `CLAUDE_CODE_FORCE_STRIKETHROUGH` to `1` makes Claude's responses render it.

```json
{
  "env": {
    "CLAUDE_CODE_FORCE_STRIKETHROUGH": "1"
  }
}
```